# Worked example: testing an MCP weather server from Claude for Desktop

A developer on Linux has finished the weather server from the Model Context Protocol (MCP) "Build an MCP server" tutorial. It exposes two tools, `get_forecast` and `get_alerts`, draws on the US National Weather Service (NWS) API, and is registered in Claude for Desktop under the name `weather`.

Before asking anything, she opens a terminal so that she can see recent MCP log entries and follow new ones:

```bash
tail -n 20 -f ~/.config/Claude/logs/mcp*.log
```

A colleague on macOS would do the same with a different path:

```bash
tail -n 20 -f ~/Library/Logs/Claude/mcp*.log
```

Her first test is "What's the weather in Sacramento?" and her second is "What are the active weather alerts in Texas?" For each, the expected outcome is that Claude for Desktop calls the tools in the `weather` server.

Next she asks about the weather in Lisbon and gets the error "Failed to retrieve grid point data". This error usually has one of three causes: the coordinates lie outside the US, the NWS API is having issues, or the requests are being rate limited. Lisbon matches the first, since a server built on the US National Weather Service can answer only for US locations. She goes back to testing with US coordinates.

Had the same error appeared for Sacramento, the location would have been ruled out. Her remaining fixes would have been to add a small delay between requests, which addresses rate limiting, and to check the NWS API status page for trouble on the service's side.